Running the same email action again should be safe wherever that can be arranged. Anthropic's email-agent demo, in the claude-agent-sdk-demos repository, sets this aim for action handlers, the TypeScript functions that execute a user-triggered, one-click operation such as archiving or sending mail. The demo's action-creator skill, which guides Claude in writing those handlers, lists the aim among its best practices under the name idempotency, with the qualifier "when possible."